**You can't put an allowlist and a blocklist on the same tool entry, so I assume a subagent's blocklist cancels the parent's allowlist?**

That either-or rule applies to a single entry, not to different agents. In a Claude Managed Agents multiagent session (beta, header `managed-agents-2026-04-01`), an agent listed in `predefined_agents` of `subagents` that sets `blocked_domains` keeps the `allowed_domains` of the session's agent and has its blocked hosts removed from that set. If the session's agent allows `example.com` on `web_search` and the listed agent blocks `forum.example.com`, the listed agent searches `example.com` without the forum, and gains nothing outside it. Blocklists also accumulate: all `blocked_domains` lists that apply to a thread add together, so a host blocked by a calling agent stays blocked further down.